# Design note: a verdict server that only scans files

**Context.** A Claude Enterprise organization plans to use the file checks (beta) of Inference hooks. Inference hooks send selected content to the organization's AI security server and wait for an allow or deny verdict. The planned server is interested only in uploads. Four platform behaviors shape the design.

**There is one circuit breaker.** File checks have no breaker of their own. Their failures add to the same count as failed prompt and tool call checks, and a trip halts every kind of check.

**Refusing a large body is a failure.** An HTTP `413` response counts against the server. With **Send file content** on, a server that rejects big request bodies can be tripped by repeated large uploads, after which prompts and files either fail or pass uninspected, as **Failure handling** dictates. *Decision:* accept the full request size. If that proves impossible, reduce **Largest file size (MB)** until file frames fit within what the server takes.

**The recovery probe is a prompt.** From 3 minutes after a trip, and while settings remain unchanged, Anthropic sends a background test request at most about once per minute. A valid allow or deny verdict resets the breaker; otherwise it stays tripped and probing goes on. *Decision:* implement prompt handling even though files are the goal.

**The Activity Feed says little about files.** Records are added for denied files and for files that proceeded because no verdict was obtainable. Each one notes that a file was involved and carries no further file data. Three cases leave no record at all:

- a file refused for its size
- a file refused with no verdict
- a file that proceeds because Anthropic can't read whether the organization may use Inference hooks

*Decision:* reports built on the feed will not be presented as a complete count of refused files.